`/v1/organizations/federation_rules` is the Claude API path for two operations on an organization's federation rules, told apart by HTTP method.

```
POST /v1/organizations/federation_rules
GET /v1/organizations/federation_rules
```

The **POST** request is Create Federation Rule, and the **GET** request is List Federation Rules. Each one requires an OAuth access token with the `org:admin` scope, and neither accepts an Admin API key.